**Hi! A region for one of our user profiles shows storage as `suspended`. I assumed that's just another word for a bucket that failed verification. Am I reading it correctly?**

Those are different states. In the Claude API's beta Google-managed data controls for Claude on Google Cloud's Agent Platform, a customer-owned storage status of `type: "suspended"` (`BetaGoogleManagedStorageRegionSuspended`) means Anthropic has withdrawn or paused its approval of customer-owned storage for that user profile. As a result, the region does not apply the storage control. A bucket that never passed verification before retries ended shows `failed` instead. The suspended status object carries `type` and `effective_bucket`, with no `failed_checks`. Also, a region moving into or out of `suspended` does not change the object's `updated_at`.